A developer whose Claude API application takes too long to finish a task wants the Claude API skill subcommand `/claude-api latency-optimize`. If the complaint is the bill instead of the wait, the matching workflow in the same skill is `cost-optimize`. Some projects have both concerns at once. In that case neither number is reported alone: the candidate changes are set side by side with a column for seconds and a column for dollars in each table.